Enterprise Frontier Safeguards combines the privacy of zero data retention with safeguards for detecting misuse across highly capable models. Data can be encrypted with the customer's own keys and kept, for a limited time, in storage the customer controls. Anthropic described it as rolling out in phases in "The enterprise guide to securing coding agents," dated November 23, 2026, where it appears among the ways Claude Code supports enterprise security expectations.